**Getting an interrupted Slack step to run again**

To make Claude repeat a step that was cut off when its machine stopped, mention `@Claude` in the thread where the work was happening. Do this in two cases: the notice asked you for a mention, or the wait it named has passed with no new post from Claude. Since the step is rerun, check earlier files and drafts and ask for anything absent to be redone. This is the recovery procedure for a Claude Tag disconnect message in Slack.